An archive-search product loads decades of newsletters into a single request. Its size check assumes that 700,000 words fit in a million tokens, which held on the team's older model. After moving to Claude Opus 5.6, bundles that pass the check turn out too large.

The cause is the tokenizer, which converts text into tokens. The current Claude tokenizer was introduced with Claude Opus 4.7. On it, 1M tokens is roughly 555k words, or about 2.5M Unicode characters. Models before it fit about 750k words in 1M tokens, which is where the old check came from. A 200k-token window is roughly 150k words.

Claude Opus 5.6 has a 1M-token context window, so the developer should rebuild the check around 555k words or 2.5M characters. These figures are approximate, so bundles should sit comfortably below them.